After an acquisition, two business units sit in one Slack Enterprise Grid, but each keeps its own Claude organization with its own settings and plan. Ravi, the integration manager, creates a channel shared across both units' workspaces. He mentions `@Claude`, gets a refusal message, and asks his administrator to make an exception for that channel.

The administrator can't make one. When a channel is shared across Enterprise Grid workspaces that belong to different Claude organizations, Claude Tag won't reply and posts a refusal message instead, and no per-channel override changes that.

The outcome depends on whether every workspace in the channel connects to the same Claude organization. If they all did and **Respond in all channels** were on, Claude Tag would reply, but only with the access and settings on the organization's **Slack** page. That case has no per-channel override either.